**Our on-call engineer needs to see whether work is piling up in an environment, without being able to take jobs away from our workers. Can Claude Models on Google Cloud (Anthropic managed) do that?**

Yes. Grant `roles/claude.viewer` (Claude Viewer) on the Google Cloud project. Reading the work queue and its statistics needs only `environments.get`, which Viewer holds, so these calls succeed:

```
GET /v1/environments/{environment_id}/work
GET /v1/environments/{environment_id}/work/stats
GET /v1/environments/{environment_id}/work/{work_id}
```

Polling is handled differently. `GET /v1/environments/{environment_id}/work/poll` uses the GET method, yet it requires `environments.processWork`, the permission for self-hosted sandbox worker actions. Only `roles/claude.user` and `roles/claude.admin` include it, so an engineer who holds only Viewer gets HTTP 403 on that route.